Access to self-hosted Claude Managed Agents is granted on request, and the request goes to your Anthropic account team. A second path exists for people whose Claude Console organization has already been given access. They sign in to the Claude Console at https://platform.claude.com and switch to that organization.